Before every install or upgrade of an MCP tunnel in Claude Enterprise, a signature check is left to the engineer, since neither Docker, Helm nor Argo CD performs one. The tool for it is cosign. Forward proxy images that were built on some other release have to be rebuilt on the verified one. The signatures being checked come from Anthropic's release workflow and cover the Helm chart, the `tunnel-gateway` proxy image and the `tunnel-client` image.